**Q: My Pinecone results come back with IDs, scores and other fields. Where's the actual text I should send to Claude?**

It sits in each match's metadata. In the Claude Cookbook's Pinecone RAG (retrieval-augmented generation) tutorial, published February 18, 2024 and written for claude-2.1, the Python code loops over `search_results.matches` and pulls out the `"description"` field:

```python
results_list = []
for keyword in keywords_list:
    query_embed = vo.embed([keyword], model="voyage-2", input_type="query")
    search_results = index.query(vector=query_embed.embeddings, top_k=3, include_metadata=True)
    for search_result in search_results.matches:
        results_list.append(search_result["metadata"]["description"])
```

In this code, `vo` is the Voyage AI client and `index` is the Pinecone index. Descriptions from every keyword's search go into the single `results_list`, which is later formatted and passed to Claude in the answer prompt.